**After I switched on streaming in the tool runner, my loop variable stopped looking like a message. What am I getting now?**

A stream. When you pass `stream=True` to the tool runner in the Python SDK, or `stream: true` in the TypeScript SDK, each pass through your loop over the runner hands you a stream in place of a message, so code written for messages needs updating. This comes up with the beta browser and computer toolsets because early start, where calls begin before Claude's response ends, needs `stream` together with `run_tools_eagerly=True` (TypeScript: `runToolsEagerly: true`). With early start on, a call that has started still happens if your loop stops early, and Claude never reads its result.